To keep requests small, the author of a warehouse inventory bot wrote a helper that trims Claude's last reply before sending back the stock lookup's answer. The helper keeps the lookup request but shortens the reasoning that came with it and discards an opaque string attached to that reasoning.

That helper should leave the reply alone. With thinking enabled in the Claude API, the follow-up request that delivers a `tool_result` has as its input every block from the previous turn plus the `tool_result` itself. The thinking block, which holds the reasoning Claude produced alongside its tool request, goes back whole and unmodified, and the opaque string, its signature, goes with it.

For the inventory bot's second turn, the input is therefore the tools, the user message, the untouched thinking block, the text response, the tool use request, and finally the tool result.